Loading detailed content only when it is needed is the reason to split a Claude Code plugin skill into a core SKILL.md plus files in `references/`. If everything sits in one file, for example a SKILL.md of 8,000 words, context bloats whenever the skill loads because the detail always comes along. The skill-development skill in Anthropic's plugin-dev toolkit lists this as "Mistake 2: Too Much in SKILL.md".